A volunteer at a community tech help desk is writing a one-page handout on AI tools that work with texting on a Mac. In his draft he has described one of them as Apple's own add-on for Claude, because it uses Apple's messaging app, and he wants to confirm that wording before printing.

The wording needs to change. Read and Send iMessages, the extension listed in the Claude marketplace on claude.com, states that it "is not affiliated with or endorsed by Apple Inc." It does work with Apple software: it lets Claude send, read and manage messages through the Messages app, using macOS automation features and after explicit permission through macOS security prompts. An accurate line for the handout would say that it is an extension for Claude that works with Apple's Messages app and has no Apple affiliation or endorsement.